**We're building a busy customer-facing assistant, plus a system where one agent hands work to lots of smaller agents. Which Claude class fits?**

Sonnet is the one to look at for both. Anthropic's July 24, 2026 article on model selection said that Sonnet is often the best choice for high-frequency customer-facing workloads. It also listed high-volume sub-agents in multi-agent orchestration setups among Sonnet's uses, which matches your second system.

More broadly, Anthropic describes Sonnet as its versatile model class for everyday tasks. It balances performance, cost and speed for the widest set of general-purpose use cases.